Six questions, arranged in pairs, cover three kinds of research impact. Asking how much was learned and how general or fundamental the object of study is gives the Basic Science framework. Breadth of use and criticality for the application make up Technology Development. The amount of good done and the number of people it reaches form Typical Invention/Application. These two-axis frameworks are the three main ones set out in the bio-research plugin's Optimization Function Selection skill, in anthropics/knowledge-work-plugins.